**Working on files that are already on your laptop**

A graduate student named Tomás keeps his thesis analysis scripts in a folder on his MacBook. So far he has been pasting each script into a chat window and copying the fixes back by hand, and the versions keep drifting apart.

He can skip the copying by opening the Code tab in Claude Desktop, where Claude Code runs inside the app, and starting a session in a **Local** environment. The environment is the setting that decides where Claude executes. Local means Claude runs on his own machine with direct access to his files, so it works on the scripts where they already are.

Before his first message, Tomás uses the environment selector to choose to run locally. He then clicks the project folder control next to the selector and picks the thesis folder as the place Claude works in.